**Q: I'm new to the Claude for Manufacturing plugin. What actually ends up in the report that the `daily-production-report` skill makes?**

The `daily-production-report` skill, part of the Claude for Manufacturing plugin in the anthropics/claude-plugins-official GitHub repository, builds a plant's morning production report. It covers six things:

- Output against plan, by line, cell and product.
- OEE (overall equipment effectiveness), with its three components of availability, performance and quality shown separately.
- The downtime log, ranked twice: by minutes and by frequency.
- Scrap and downtime priced in dollars, with the rate assumption stated.
- Week-over-week movers.
- The exceptions that need a decision today.